One routine covers both plain and mixed tool calls in the Claude Messages API. Send the assistant `content` back as received, add a user message holding nothing but `tool_result` blocks for the client calls your code ran, and pass the same `tools` array. Applied to every `tool_use` response, these steps make it unnecessary to detect a waiting server tool, meaning a `server_tool_use` or `mcp_tool_use` block with no result yet. Still return a `container` ID or the same `mcp_servers` when those are involved. The Resumable Messages beta uses its own procedure.